`b.Content.Type` marks a successful, readable code execution result with a different string for each block in the Anthropic Go SDK. On a `BashCodeExecutionToolResultBlock` the value is `"bash_code_execution_result"`, and on a `CodeExecutionToolResultBlock` it is `"code_execution_result"`. After either match, `b.Content.Stdout` holds the output and `b.Content.ReturnCode` holds the exit code.

```go
case anthropic.BashCodeExecutionToolResultBlock:
    if b.Content.Type == "bash_code_execution_result" {
        fmt.Println(b.Content.Stdout, b.Content.ReturnCode)
    }
case anthropic.CodeExecutionToolResultBlock:
    if b.Content.Type == "code_execution_result" {
        fmt.Println(b.Content.Stdout, b.Content.ReturnCode)
    }
```